While mapping traffic for a new desktop assistant, a network engineer at a university stops at the link to staff mail and documents. He wants to know whether that link can run straight from a laptop to Microsoft, with nothing else along the way.

It can with the local Microsoft 365 connector for Claude Desktop, which Anthropic described on June 22, 2026 for organizations using AWS, Google Cloud, or Microsoft Foundry. With the local connector, the connection stays between the device and Microsoft, and the connector can run entirely on the device.

Anthropic recommends this option for the strictest residency requirements, that is, rules about where data may be kept. The Microsoft 365 connector's job is to give Claude access to mail and documents.